**Migration note: adapting an OAuth server that expects client secrets**

Many authorization servers authenticate every caller of the token endpoint. Workload authorization grants, the signed JWTs that let agents in Claude Managed Agents obtain access tokens for your MCP server (beta, by request), arrive differently. This is what Anthropic sends, with line breaks added for readability:

```http
POST /token HTTP/1.1
Host: auth.example.com
Content-Type: application/x-www-form-urlencoded

grant_type=urn%3Aietf%3Aparams%3Aoauth%3Agrant-type%3Ajwt-bearer
&assertion=eyJhbGciOiJFUzI1NiIs...
&resource=https%3A%2F%2Fmcp.example.com%2Fmcp
&scope=tickets%3Aread
```

**Change 1: the token endpoint.** The request has no client ID and no secret. Your server needs to accept RFC 7523 JWT bearer requests without client authentication, and it needs to expose the header and claims of the JWT in `assertion` so that you can inspect them.

**Change 2: resource handling.** Anthropic copies `resource` from your protected resource metadata. Confirm that it points to an MCP server that this particular customer is permitted to use.

**Change 3: authorization server metadata.** Add `urn:ietf:params:oauth:grant-type:jwt-bearer` to `grant_types_supported`. You can also add `urn:ietf:params:oauth:grant-profile:wag` to `authorization_grant_profiles_supported` to advertise support, although that entry is optional.

**Change 4: ordering.** Anthropic locates the token endpoint by reading the metadata that MCP authorization defines. When the protected resource metadata lists several authorization servers, the first entry is the one used. If you run the old and the adapted server side by side, put the adapted one at the top.

**Change 5: the MCP server itself.** An internal hostname or a nonstandard port won't do. The server needs a public `https` URL on the default port, the streamable HTTP transport, and an implementation of MCP authorization.